**Q: What does the launch-your-agent skill suggest when a founder says "don't let it rewrite our reference docs", or raises compliance or data residency?**

Each concern has its own mechanism in Claude Managed Agents. For reference docs, the skill points to a memory store attached `read_only`, which the agent can consult but not change. For compliance or data residency, it points to a self-hosted sandbox environment on the founder's own infrastructure. Anthropic's skill classes both as hardening when they come up in question 6 of its founder interview ("What must it never do?"), so neither is built into v0, the first version. They are written into Next directions with the mechanism named, for the founder to apply after the session.